**When PHP gained a Bedrock Mantle client**

Developers who need a client for Bedrock Mantle in PHP have had one from Anthropic since 2026-04-07. It shipped in version 0.11.0 of the Anthropic PHP SDK. The Mantle client came later than the SDK's Bedrock client, which was introduced in version 0.6.0 on 2026-02-19. Version 0.10.0 carried the same release date as 0.11.0 but listed different features.